At quarter end, an analyst wants to check which cost code a finished piece of work carries in claude.ai. If the project was archived, its labels can still be looked up and changed, just as for any other project. If it was deleted instead, the lookup returns a `404` error. Both outcomes come from the project tag endpoints of the Admin API, which eligible Claude Enterprise organizations can use in beta to manage those labels.